Having written several custom tools for a bike repair chatbot, each with a name, a description and a JSON Schema for its inputs, a developer begins drafting the same three parts for looking up manufacturer manuals online. What should the schema for a search query contain?

Nothing has to be drafted. Web search and web fetch in the Claude API are server-side tools, meaning that they run on Anthropic's infrastructure, and each one is declared in the `tools` array with only a type and a name:

```json
[
  { "type": "web_search_20260318", "name": "web_search" },
  { "type": "web_fetch_20260318", "name": "web_fetch" }
]
```

The `type` carries the dated tool version. With these two entries in the request, Claude can search the web for a manual and retrieve the page content, handling queries, fetching and result processing automatically.